The SDK worker for self-hosted sandboxes in Claude Managed Agents (beta) acts on the permission outcome of each custom tool call, where a custom tool is one your own code runs. This behavior applies to the SDK versions documented as supporting it. If you build a worker of your own, write it to act on the permission outcome as well.